# Data modeling: storing Claude Enterprise groups and custom roles in a local database

Claude Enterprise uses role-based access control, abbreviated `rbac` in Admin API paths such as `/v1/organizations/rbac_groups` and in scope names. A group is the link between members and custom roles. A company that mirrors this data for several organizations under one parent organization should model ownership carefully.

**Groups table: one row per group, with no single owning organization.** A group belongs to the parent organization and to every organization beneath it. Store `source_type` as a two-value column: `direct` marks a group made in claude.ai, and `scim` marks one provisioned by the identity provider.

**Roles table: tied to an organization.** Role catalogs are separate for each organization. A shared group can therefore list a role ID that the current key cannot resolve. When the role belongs to a different organization under the same parent, `GET /v1/organizations/rbac_roles/{rbac_role_id}` answers 404 for that key, so a 404 alone is not proof that the role was deleted.

**Group-to-role links: filled from `role_ids`.** The field lists attached custom role IDs, and the custom role endpoints turn them into names and permissions. The sync should act on the value as follows.

| `role_ids` | Action |
| --- | --- |
| A list of IDs | Replace the stored links |
| `[]` | Clear the links, since the group has no roles |
| `null` | Keep the stored links and read again, since role data was temporarily unavailable |

**Sync log: record which key ran.** A key issued for one organization may hold `read:rbac_groups` and `write:rbac_groups`, and it sees the groups available to that organization. Only a key that works across all organizations sees every group. Deleting local rows that a single-organization key did not return could erase valid groups.